**Migration guide: from a resend-everything loop to a message thread (Python SDK)**

Many Messages API clients append each turn to a list and upload the whole list every time. Message threads (beta on the Claude API) let such a client upload only what is new. No helper is required: an ordinary SDK request, cURL, or the CLI can carry the `thread` field.

1. Put the `message-threads-2026-08-12` beta header on every request of the thread, including all later turns. In Python it goes in `betas`.
2. Mark the first request with `thread={"type": "create"}` and send `system`, any `tools`, and the full conversation.
3. On the next request, repeat `model`, `cache_control` and `betas`, send `max_tokens`, omit `system` and `tools`, and point at the previous response.

```python
client = anthropic.Anthropic()

first = client.beta.messages.create(
    model="claude-opus-5-6",
    max_tokens=1024,
    cache_control={"type": "ephemeral"},
    system="You help people plan vegetable gardens.",
    messages=[{"role": "user", "content": "My plot is mostly shaded."}],
    thread={"type": "create"},
    betas=["message-threads-2026-08-12"],
)

second = client.beta.messages.create(
    model="claude-opus-5-6",
    max_tokens=1024,
    cache_control={"type": "ephemeral"},
    messages=[{"role": "user", "content": "Which greens would grow there?"}],
    thread={"type": "continue", "previous_message_id": first.id},
    betas=["message-threads-2026-08-12"],
)
```

4. Stop passing the history list as `messages` on continue requests, but keep the list in your application for replays. A continue request usually opens with a `user` message holding either the next user turn or the `tool_result` blocks that answer a `tool_use` in the previous response. The API does not compare incoming messages with stored ones, so a repeated message can end up in the conversation twice or cause an error. Starting a continue request with the previous response is one case that returns an error.

The top-level `cache_control` requests prompt caching on each turn. A conversation as short as this one may cache nothing, because caching begins only once the full conversation plus `system` and `tools` reaches the minimum cacheable length.